**How Claude Code picks the shell for Bash tool commands**

Left to auto-detect, Claude Code runs Bash tool commands in your `$SHELL` if that is `bash` or `zsh`. Failing that, it searches `PATH` and standard install locations, taking the first working `zsh` and then `bash`. To choose a particular binary yourself, such as `/opt/homebrew/bin/bash`, put its path in `CLAUDE_CODE_SHELL`. Only `bash` and `zsh` qualify. A `fish` path, or a path that doesn't work, is disregarded and auto-detection takes over again.